**I used the Claude Science desktop app for months. Where do I download the latest version, and what happens to my old work?**

There is no newer version to download, because the standalone Claude Science desktop app has closed. Claude Science has moved into Claude itself, where it is now something you turn on.

Your earlier work can come with you. People who used the desktop app before can add their work to Claude at https://claude.ai/move-claude-science, and Anthropic has a migration FAQ for questions about the move. Once you have added Claude Science in Claude, open a chat on a computer and select a result in Claude's answer to explore it in an interactive viewer beside the conversation.